**Didn't the CTO of Hebbia call Claude Opus 4.6 a watershed moment for spreadsheet agents?**

That remark came from someone else. Nico Christie, Co-Founder & CTO of Shortcut AI, said: "Real-world tasks that were challenging for Opus [4.5] suddenly became easy. This feels like a watershed moment for spreadsheet agents on Shortcut."

Hebbia's CTO, Aabhas Sharma, commented on presentations: "With Claude Opus 4.6, creating financial PowerPoints that used to take hours now takes minutes." Sharma also reported tangible improvements in attention to detail, spatial layout, and content structuring. Both quotations appeared in Anthropic's February 5, 2026 article "Advancing finance with Claude Opus 4.6."